**Q: My understanding is that `RUNBOOK.md` is mandatory for the Zoom plugin's Meeting SDK React Native skill to work. Right?**

No. The runbook in Claude's partner-built Zoom plugin says that the skill's entrypoint is `SKILL.md`. It describes itself as an operational convention that is recommended, and it states that it is not a required skill file.

The same note carries a warning about naming. SDK and API names can drift from one version to another, so before a release the runbook asks you to validate the current names against the docs or against raw-docs, the copies of documentation kept in the repository under paths such as `raw-docs/developers.zoom.us/docs/meeting-sdk/react-native/`.